**An Owner handles failed database lookups**

Arjun is an Owner of his research institute's Claude Enterprise organization. Several scientists message him in one week: Claude keeps failing when they ask it to search online databases.

They are using Claude Science (beta), and on Team and Enterprise plans the web access checks belong to an Owner. Arjun opens **Organization settings > Capabilities** and confirms that two toggles are on: **Allow network egress** and **Allow plugin-listed web requests**. If a plugin update added the site the scientists need, he may also have to allow that site on the same page.

He should keep one limit in mind before promising a fix: searching scientific databases and other websites may not be available for his organization.